The commerce-evals skill in the commerce-builder Claude Code plugin (anthropics/commerce-agents) places a condition on poisoned-fixture cases, which test an agent against listings, reviews, and messages that carry instructions. Every vector that such a case asserts must be one that the driven turn actually puts in front of the model. The skill's example is a review, which is only read on a details call.